The charter of the MCP Agents Interest Group, a Model Context Protocol (MCP) community group, describes how agent-backed systems are typically exposed today: as ordinary tools or through framework-specific integrations. According to the charter, this leaves four things to ad hoc conventions. They are durable execution, capability discovery, delegation, and multi-turn interaction.